**What in-app cloud sign-in changes in Claude Code**

An organization that manages Claude Code in the terminal and in VS Code from the Enterprise Admin Console can have Claude Code itself sign developers in to the organization's cloud provider. This is called in-app sign-in, and it comes in three kinds: Google, Workforce Identity and Entra ID.

The changes reach a developer who is signed in to the organization with the first Claude Code version that has the organization's kind of in-app sign-in. One case waits longer. When the sign-in flow is `broker`, the changes arrive only after the admin allows browser sign-in in place of the broker and the developer has Claude Code 2.1.345 or later. Admins should tell developers before either change happens.

The first thing a developer notices is that Claude Code refuses every prompt, including prompts sent through `claude -p`, until the in-app sign-in is done. In Claude Code the developer runs `/login`. A developer who uses VS Code opens a terminal instead and runs:

```
claude auth login --organization-gateway
```

The second change is less visible: the developer's own cloud credentials stop signing model requests. On Google Cloud that means credentials such as a `gcloud` login or a key file. On Microsoft Foundry it means credentials such as an `az login`, or a Microsoft Foundry key or service principal in the developer's shell. Earlier Claude Code versions, which lack the in-app sign-in, do sign model requests with these credentials.

Commands, hooks and MCP servers that Claude Code runs don't use the in-app sign-in. For Google Cloud they use the developer's own Google Cloud credentials, if there are any. A developer's `gcloud` login can therefore still serve a hook even though it no longer signs model requests.